**Q: Planning question. Is staying on Claude Sonnet 4.5 or Claude Opus 4.5 a safe way to keep our prefill-based Messages API code running?**

A: It depends on the model and the platform. On Anthropic-operated platforms, Claude Sonnet 4.5 is already retired, and all requests to a retired model fail. Claude Opus 4.5 is deprecated on those platforms. Partner-operated platforms set their own retirement schedules, so the status there can differ.

Swapping the model name won't be enough when you migrate. The recommended replacements for both Claude Opus 4.5 and Claude Sonnet 4.5 don't accept a prefill, meaning a final `assistant` message that you write for Claude to continue. Code that relies on one needs reworking so that `messages` ends with a `user` message, with structured outputs or system prompt instructions shaping the reply.